# Troubleshooting: my Claude invoice doesn't match my plan price

**Applies to:** Claude Pro, Max, and Ultra plans purchased on the web.

**Symptom:** The amount on an invoice from Anthropic differs from the price of the plan.

Two causes are the most common, and each one appears as its own line on the invoice.

**Cause 1: you changed plans in the middle of a billing cycle.**
A mid-cycle change is charged at a prorated amount. On an upgrade, the billing cycle resets and you are invoiced right away for a whole cycle of the new plan, reduced by the value you had left on the old plan. Going from Pro to Max, for instance, costs one month of Max less whatever was unused in your current Pro cycle. Expect the full price on the renewal invoice that follows.

**Cause 2: a credit or applied balance lowered the amount due.**
Look for a line labeled "Applied balance." It means a credit that was already on your account paid some or all of this invoice. Nothing new was charged on that line, and the invoice was not discounted.

**Where such a credit can come from:** With some mid-cycle plan changes, the old plan's current cycle has more value remaining than one cycle of the new plan costs. The surplus stays on your account as a credit and goes towards later invoices automatically, so you do not need to apply it yourself.